**How do I smoke-test EFS with customer-owned storage, and how much does a pass prove?**

For Enterprise Frontier Safeguards (EFS, in beta) on Claude Models on Google Cloud (Anthropic managed), the test has two moves. Send test requests, free of sensitive data, to the new workspace. Then confirm that objects arrive in your Google Cloud Storage bucket.

A pass proves less than you might assume. The objects you see are Sealed Safety Data, so they don't show that Transcripts or Safety Cases (the cases your team reviews under EFS) arrive. The bucket setting for those is a separate check: select the workspace on the Claude Console's Workspaces page and look at **Cases, transcripts** under **Data retention**. New objects also don't confirm the change if another workspace already sends data to that bucket.